A prototype and a busy production service need very different request volumes from the Claude API, and rate limits, which affect how many requests can be made, differ for that reason. Entry-level limits suit a first project, increased limits suit an application that is gaining users, and the highest standard limits suit production. These three levels are the usage tiers named Start, Build and Scale, in that order. A team that outgrows Scale asks Anthropic's sales team for more.